Elena, a consultant, has started with a client that uses DataHub. She has added the DataHub Skills plugin from the Claude marketplace, but her new laptop has no link to the client's catalog, no command-line tool and no login configured. She wants to know how to get connected.

The plugin has a slash command for this:

```
/catalog-setup
```

It sets up the DataHub connection, installs the CLI (command-line interface), and configures authentication and default scopes. The three gaps on Elena's machine line up with what it does: the missing link is the connection, the missing tool is the CLI, and the missing login is authentication. It is one of the plugin's five catalog commands, alongside `/catalog-search`, `/catalog-enrich`, `/catalog-lineage` and `/catalog-quality`.